Targeting Java 25 is done in the build file of the Claude API Java quickstart, and each build tool has its own way to say it. Gradle users of the Anthropic Java SDK declare a toolchain in `build.gradle.kts`:

```kotlin
java {
    toolchain {
        languageVersion = JavaLanguageVersion.of(25)
    }
}
```

Maven users put the number 25 in a `pom.xml` property named `maven.compiler.release`. That Maven file also fixes the source encoding as `UTF-8`, through a second property called `project.build.sourceEncoding`.